**Q: GDPR lawful basis. Does the privacy-legal triage state one?**

It does when two conditions hold: GDPR is in your configured regulatory footprint, and the result is PIA REQUIRED or DPIA MANDATORY, meaning that a privacy impact assessment or a data protection impact assessment is needed. In that case the use-case-triage skill from Anthropic's claude-for-legal repository has Claude fill in a lawful basis line, naming the legal ground for the processing. The template offers four options: Consent, Contract, Legitimate Interest or Legal Obligation. If Claude can't settle the basis at the triage stage, the template provides a fifth answer, "unclear — needs determination in PIA," which leaves the question for the assessment itself.